A property manager's maintenance bot has grown a tangle of `if` statements around each reply. It runs a message thread (a server-stored conversation, beta header `message-threads-2026-08-12`) with server-side `fallbacks` on the Claude API. One fixed sequence replaces the tangle:

1. Read `stop_reason`. After `"refusal"`, create a new thread that omits or rephrases the turn, unless the response contains a `compaction` block. After `"schema_enforcement_failed"`, run no tool calls and create a new thread without that response.
2. Otherwise, check `usage.iterations` for a `fallback_message` entry. With none, continue the thread as usual.
3. With one, a fallback model answered and the turn wasn't stored. Send the full conversation in a new create request.
4. Put the response to that create request through step 1 as well. Once it has no `fallback_message` entry, continue the new thread from its `id`.